After a redesign, the makers of a podcast transcription editor consider registering a fresh OAuth app in the Claude Console and retiring the old one. Many customers already pay for the editor's Claude usage from their own Claude organizations.

That arrangement is Linked billing, in beta on the Claude API, and the plan would strand those customers. A customer's connection, the link between the product and the customer's Claude organization, works only with the app that the customer linked. A newly registered app has its own connections and can't use the ones that the old app collected.

The team should keep Linked billing on one production app for as long as the product offers it. A separate app can be registered for testing, while paying customers remain on the single production app.